The `inference_geo` pin on a Claude Managed Agents model configuration is optional. It fixes the geography that serves model requests for sessions running that agent. An agent without the pin follows the workspace's default inference geo on each request. Separately, Managed Agents respects the workspace geo set in the Claude Console, the setting that controls where data is stored at rest and where endpoint processing occurs.